Changing server settings on self-hosted Claude Managed Agents depends on how the Docker Compose stack was started. If it includes `docker-compose.oidc.yml`, which brings in the mock sign-in provider for the console, `compose.config.yaml` is the wrong file to edit. The procedure has two steps: modify the configuration, then run `docker compose restart cma-server`. For a stack with the mock provider, the configuration file is `compose.config.oidc.yaml`.